Order matters when moving self-hosted Claude Managed Agents to non-streamed replies:

1. Bring the read timeouts on the model gateway and its proxies up to `limits.model_call_timeout`, whose default is 20 minutes.
2. On another provider, remove the settings that `gateway` rejects, since they prevent startup, and then switch to `gateway`.
3. Flip the switch that stops streaming and apply the change.

The switch in the final step is `inference.gateway.streaming`, and its value should be `false`.